**One or two supports per task, counted by placement**

At most 1–2 scaffolds may be embedded in a single task on a differentiated social studies worksheet, and placement decides what counts. A sentence support printed on the task itself is counted, as are organizers and annotation prompts placed there. The same kind of sentence support at the top of the worksheet is a header-level feature and is exempt, like the vocabulary box. Teacher-side tools, namely conferring prompts and tiered texts on request, are also exempt. Anthropic's `k12-lesson-differentiation` skill calls this limit the scaffold density cap.